Inheat Control, written with a lowercase "h", is the name of the connector included in the InHeat Control plugin for Claude. It connects to ai.inheat.hu. The connector is one of the plugin's three components, alongside the "control" skill and the /project-health command. The plugin it belongs to is read-only and is intended for InHeat customers in the European Union.